An administrator who adds an organization user or developer to a Claude Platform workspace chooses among Workspace User, Workspace Limited Developer, Workspace Developer and Workspace Admin. One workspace role is missing from the assignable set because nobody can grant it by hand. That role is Workspace Billing, which comes only through inheritance. For a member to have it, the member must hold the organization `billing` role.